**Three quick ones on what happens to images sent to Claude**

*1) Does it see the camera model stored in the file? 2) Training data? 3) Can I purge uploads?*

1. No. Claude neither receives nor parses any metadata from images passed to it. If a detail like the camera model matters, put it in the text of your prompt.
2. Anthropic does not use uploaded images to train models. Its privacy policy page describes how uploaded images and other data are handled.
3. In general you cannot delete an uploaded image. The exception is the Files API, where you upload a file once and reference it by `file_id`: images uploaded that way can be deleted through the Files API.